**Q: How is Zoom's Video SDK Flutter wrapper layered?**

The video-sdk skill of the partner-built Zoom plugin, in Anthropic's knowledge-work-plugins repository, describes the Zoom Video SDK Flutter wrapper as having four layers:

1. The core platform wrapper, which consists of `ZoomVideoSdk` and the platform channel.
2. The session object, along with the user and session state models.
3. The domain helpers, which cover feature areas such as audio, video, chat, share and recording.
4. The event channel, which works through `ZoomVideoSdkEventListener` and `EventType` constants.

The skill lists these layers on its SDK Architecture Pattern page, where it characterizes the wrapper overall as exposing helper-centric APIs and event constants.